**Unbroken run of thinking blocks**

An unbroken run is what the prefix check requires of the thinking blocks in a request to a Claude model with preserved thinking, such as Claude Opus 5.5. The blocks aren't compared as content. Instead, every block you send, apart from the first, must have the same previous thinking block it had when Claude produced it. Leaving out the oldest blocks, the newest blocks, or all of them satisfies the rule. Leaving out one in between fails the check.